**Miro connector: diagramming**

The Miro connector lets Claude draw diagrams directly on the Miro canvas, under a use case named "Visualize complex ideas". The input can be a prompt, a PR (pull request) or a spec. Four diagram types are named as outputs: architecture, sequence-flow, ERD (entity-relationship diagram) and user-journey. The connector is listed on the claude.com marketplace.